**An MCP extension headed toward the core protocol**

Eventual inclusion in the core Model Context Protocol (MCP) is the stated direction for one extension that deals with asynchronous workloads. The roadmap update of 2026-11-16 mentions this beyond the deliverables prioritized for the period, saying that the maintainers expect work on the extension to continue. Since roadmap priorities may shift, developers should treat it as an extension for now. The extension is Tasks, tracked as Specification Enhancement Proposal SEP-2663.